**My colleague says the `sts:ExternalId` in an EFS trust policy is just our organization ID. The stack I'm reviewing shows three colon-separated parts. Who's right?**

Your stack is normal, and the value is never the bare organization ID. To assume the transcripts role or the review role in an Enterprise Frontier Safeguards (EFS) customer-held Amazon S3 setup, Anthropic must present one of two forms. With a user profile ID set, it is `anthropic-efs:${OrganizationId}:${UserProfileId}`. Without one, it is `anthropic-efs:${OrganizationId}`.

The CloudFormation template picks between them with the `HasUserProfileId` condition:

```yaml
sts:ExternalId: {"Fn::If": [HasUserProfileId, {"Fn::Sub": "anthropic-efs:${OrganizationId}:${UserProfileId}"}, {"Fn::Sub": "anthropic-efs:${OrganizationId}"}]}
```

Three parts means that a user profile ID was set.